**`"name": "Default"` in a Get Workspace response**

`"name": "Default"` is what Get Workspace returns for the default workspace of a Claude Console organization. It is useful when results from the beta Usage and Cost Analytics API contain a `workspace_id` that nobody recognizes. Pass that ID to Get Workspace and read the name: this value tells you that the usage or cost on those rows belongs to the default workspace.